After installing the pods for Claude agent sessions, Yuki plans to open a shell in the dispatcher's pod and run the install check from there, reasoning that the credentials are already mounted.

That is the wrong place for it. `cma-dispatcher preflight`, the check for a Claude Managed Agents self-hosted sandbox install made with the `cma-sandboxes` chart, runs from her own machine with her kubeconfig. It reads templates, RuntimeClasses, StorageClasses, the namespace and the Deployment, and the dispatcher's Role does not grant those kinds.

On her machine the command needs the same three variables that the environment Secret holds, and the base URL must be one that her machine can reach. On an `eks` or `generic` cluster she runs:

```sh
ANTHROPIC_ENVIRONMENT_KEY="$KEY" ANTHROPIC_ENVIRONMENT_ID="$ENV_ID" ANTHROPIC_BASE_URL="$BASE_URL" \
  cma-dispatcher preflight -namespace cma -skip-network-probe
```

On GKE she adds `-claim-mode direct -api-version auto`. The flag `-skip-network-probe` is needed until the network probe exists.